"Both prompts are constants, so nothing is re-rendered," argues the maintainer of a genealogy research helper. It alternates between two Claude models, each with a hard-coded system prompt and tool set, and a small script that diffs consecutive requests is the only test.

Constants do not protect it. With preserved thinking on the Claude API, the prefix check asks whether the conversation before a replayed `thinking` block is unchanged. When one model prefix-checks another model's blocks, a fixed prompt or tool set per model is a break, even though neither one ever changes. The fix is the same `system` and `tools` for both models.

The script is also unreliable here. With per-model prompts, a diff of two requests can flag a pair that the API accepts and pass a pair that it rejects, so each result needs confirming against the API itself.